**Five terms behind per-customer credentials in Claude Platform Linked billing**

*Beta Service.* Per-customer credentials come from Claude Platform OAuth, which is prerelease software. It is provided under your agreement with Anthropic, such as the Commercial Terms of Service, together with the Service Specific Terms. Endpoints, parameters and behavior can change while the beta lasts, and the service might not be suitable for production use.

*Connection.* This is the record that ties a customer's Claude organization to one of your user profiles. When you link a customer, the code exchange returns the connection ID along with that customer's OAuth tokens, including an access token that can bill only that customer.

*Offline access.* Two conditions must hold before you receive a refresh token: the Offline access setting is on for your app, and the customer approved `billing:attribution offline_access`. Some customers may have approved without `offline_access`. They can approve again, and the new approval replaces their connection without anyone unlinking first.

*Client assertion.* Your app proves its identity on a refresh request with its `client_id` plus a client assertion. The assertion is a JWT that your identity provider issues for the app's Expected audience, and it is set up as the app's client authentication. Anthropic's refresh samples find it in one of two places: the file whose path is in the `CLIENT_ASSERTION_FILE` environment variable, or the `CLIENT_ASSERTION` shell variable.

*Default workspace.* Every request sent with a customer's access token runs in the workspace that you set as your app's default. Archiving that workspace revokes every token in it.